**Q: I've set up specialist teams before and watched them drift into their own little world. How should an AI center of excellence be organized to avoid that?**

Two structural features come up in Anthropic's Enterprise AI Transformation Guide for Life Sciences. The guide says that centers of excellence, its term for specialized teams dedicated to sustaining and expanding AI capability, should be structured with clear accountability and with cross-functional representation. The second feature addresses your concern directly, since the guide describes cross-functional representation as what prevents siloed thinking. Consistent with that, it recommends that the membership include domain experts from each major function, along with technical architects and data scientists.